**I can't find the OAuth scope setting in the Connect workload wizard**

*Trying to give our infra repo's GitHub Actions workflow `org:admin`. I see no field for it.*

Look under **Advanced rule options**. The full route in the Claude Console is the Workload identity page at `platform.claude.com/keys/workload-identity`, then **Connect workload**, then that advanced group, where you set the federation rule's OAuth scope to `org:admin`.

Having chosen that scope, the wizard takes care of the target. It either creates the new service account with the Admin organization role or asks you to select an admin service account you already have.

Be strict with the match condition. The rule should identify exactly one workload, such as that workflow in your infrastructure repository, and avoid a broad pattern, since whatever matches can obtain organization-wide admin access.